**Q: If I only care about test coverage and error handling, I can just put both words after the PR Review Toolkit's review command with a space between them, right?**

Yes. The `/pr-review-toolkit:review-pr` command takes its review aspects, the areas you want checked, as space-separated arguments. Passing `tests errors` limits the run to test coverage and error handling. A single aspect works the same way: `comments` reviews only code comments, and `simplify` simplifies code after it has passed review.

```
/pr-review-toolkit:review-pr tests errors
# Reviews only test coverage and error handling

/pr-review-toolkit:review-pr comments
# Reviews only code comments

/pr-review-toolkit:review-pr simplify
# Simplifies code after passing review
```